Content in one request of a bulk submission does not leak into its neighbors, even though they travel in the same batch, because Claude Platform processes every request independently. The output does not stay downloadable forever either: availability is limited to 29 days, and Anthropic's data retention policy governs the results. Both properties are part of how the Message Batches API handles privacy and data separation.